A research agent might look up several independent records, one slow lookup at a time, while Claude waits for the results. Because those calls only read data, they can run concurrently and begin as each finishes streaming; repeats can be cached and timeouts added. The Claude API latency levers described here fall under agent-loop efficiency. Be careful with them, or leave them out, where a tool has side effects, where order matters, or where the tool returns almost at once.